When agentic coding tools became increasingly popular, much of the code they generated went without proper review or testing and was not aligned with architectural standards. That growing risk is what the code quality company Qodo, a Claude customer, says it set out to address. Its aim was for teams to move fast and still ship reliable, production-grade software. Qodo Product Manager Avishay Bikowsky summed up the objective in Anthropic's customer story: "The core goal was to eliminate the speed-quality tradeoff in software development."